**Questions and answers on agentic coding for operations and migration work**

*How does Anthropic define an agentic coding tool?*

In its guide on scaling agentic coding across an organization, Anthropic defines these tools as AI systems acting as autonomous coding agents. They are capable of understanding context, planning how to approach a task, and carrying out entire coding tasks.

*Do these tools work with no human involvement at all?*

The definition does not go that far. Anthropic's wording is "minimal human oversight."

*Is this the same thing as AI code generation?*

The guide treats the two as distinct. It says agentic coding tools represent a leap beyond traditional AI code generation.

*What can an on-call team do with them?*

Anthropic says Site Reliability and DevOps teams can build custom agents to automate incident response. Such agents handle both the triage and the resolution of on-call incidents automatically.

*Can they help with old systems?*

According to the guide, they can. Migrating COBOL, SAS, and other outdated systems to modern backends becomes easier, and Anthropic makes the claim for teams across industries, not for one sector.

*What change in timeline does Anthropic describe for these migrations?*

The guide says that projects which would run for multiple years turn into initiatives lasting months.